**How is the Cloudflare piece defined in the Docker Compose version of MCP Tunnels? I want to know what it needs from me.**

The `cloudflared` service runs Cloudflare's tunnel agent, which opens the outbound-only connection for MCP Tunnels (private beta). Its core settings in the reference `docker-compose.yaml` are these, with hardening, restart and logging options left out:

```yaml
cloudflared:
  image: cloudflare/cloudflared@sha256:6b599ca3e974349ead3286d178da61d291961182ec3fe9c505e1dd02c8ac31b0
  command: tunnel --no-autoupdate --config /etc/cloudflared/config.yaml run
  environment:
    - TUNNEL_TOKEN
  volumes:
    - ./config/cloudflared-config.yaml:/etc/cloudflared/config.yaml:ro
```

You supply two things: the `TUNNEL_TOKEN` environment variable and the file `./config/cloudflared-config.yaml`, which is mounted read-only. The image digest can be verified on Docker Hub at https://hub.docker.com/r/cloudflare/cloudflared/tags.